**Worked example: a subgroup analysis under the clinical-trial-protocol skill**

This example follows Section 9.4.7 as Anthropic's clinical-trial-protocol skill (anthropics/healthcare repository) specifies it in the Step 4 reference. The trial is hypothetical: a two-arm study whose primary endpoint is mean reduction in systolic blood pressure at 6 months.

**Naming the subgroups.** The protocol lists them in advance: age under 65 versus 65 and over, sex, race/ethnicity, baseline disease severity, and disease-specific groups such as biomarker status, disease stage or prior treatment. It states that the aim is to explore how consistent the treatment effect is, and that the work is hypothesis-generating, not confirmatory.

**Testing for a difference.** To ask whether the effect differs by age group, the analyst fits a regression model with an interaction term:

```
Outcome = Treatment + Subgroup + Treatment×Subgroup + [Covariates]
```

The p-value of the `Treatment×Subgroup` term indicates whether the effect differs between subgroups.

**Reading the result.** Suppose that p-value is 0.07. It misses 0.05 but falls under the skill's level of P < 0.10, which is considered suggestive of interaction. The skill sets the more lenient level because these tests have low power. The report describes the age difference and notes that it is exploratory.

**Displaying it.** A forest plot shows the estimate and 95% CI for every subgroup, with the overall treatment effect included for comparison. Here the estimate is a mean difference; other endpoints use an odds ratio (OR) or hazard ratio (HR).

**Reporting it.** Several subgroups were tested with no multiplicity adjustment, so the age finding could be a false positive. It appears in the exploratory analyses section, clearly labeled exploratory, with its limitations acknowledged.